**HIPAA status of Claude's file upload feature?**

*I'm filling in a table of Claude Platform features and their data handling status. What goes in the HIPAA column for the feature where you upload a file and reference it by ID?*

Write "not eligible". That feature is the Files API, which lets you upload content once, receive a `file_id` and reuse it in later requests, and it is not HIPAA eligible. The endpoint this status applies to is `/v1/files`. If your table also has a column for zero data retention (ZDR), the entry is the same, since the Files API is not eligible for ZDR either. For a retention note, files are kept until they are explicitly deleted or reach their configured expiration.